A legal team that wants to run agents behind its own workflow engine can deploy them through the Claude Managed Agents API, while a team working in Claude Cowork or Claude Code can install the same material as a plugin. Neither path changes the skills or the system prompt, because both come from a single source. This two-route design applies to everything in Claude for Legal (anthropics/claude-for-legal), whose README puts it as "you choose where it runs."